**Q: I never set `crossSessionInbound`. How does Claude Code decide what to do with messages from my other sessions? And surely auto mode counts as skipping permissions?**

When no `crossSessionInbound` value applies, Claude Code decides message by message from the permission modes of the sending and receiving sessions, with exceptions such as messages refused in some Agent SDK apps. It sorts sessions into two classes: those that bypass permission prompts, and all others.

Auto mode isn't in the bypassing class. Auto, `acceptEdits` and `dontAsk` all count as prompting. Plan mode counts as bypassing in interactive terminal sessions where bypass permissions are available. Under this default, a prompting receiver holds only messages from senders that identify as bypassing, and a bypassing receiver holds messages unless the sender also identifies as bypassing.